**When the organization's setup changes SSH troubleshooting in Claude Desktop**

Two organizational situations change how you handle a failed SSH session in Claude Desktop. In a company that runs Desktop through a third-party provider, Amazon Bedrock for example, certain failure causes and repair steps are different, and a separate third-party SSH guide should be read alongside the standard steps. The other situation is an error that refers to your organization's settings. Forward such an error to your organization's administrator, along with a link to "SSH for administrators". Do the same when Desktop displays `Blocked by policy`.